`computer_toolset_20260801` is the stable version of the computer use tool on the Claude API and needs no beta header. It succeeds two beta versions: `computer_20251124`, which requires `computer-use-2025-11-24`, and `computer_20250124`, which requires `computer-use-2025-01-24`. Those earlier versions are available on the models listed for them. `browser_toolset_20260801` has no predecessor, being the first version of the browser use tool.